The `ppt-template` command in the financial-analysis plugin of Anthropic's anthropics/financial-services repository ends with two numbered steps. Step 4, "Execute the skill workflow", tells Claude to do four things with the user's PowerPoint template: analyze its structure (layouts, placeholders, dimensions), generate a skill directory with `assets/` and `SKILL.md`, create an example presentation to validate the result, and package the skill. Step 5 tells Claude to deliver the packaged skill to the user.